**Q: I don't have Canva hooked up. Does that mean the ad-manager skill can't finish the visual side of my ad?**

You still get finished work, in a different form. The ad-manager skill in Anthropic's Small Business plugin gives Claude two paths. When Canva is connected, Claude generates the ad asset itself. When Canva is not connected, the deliverable is the creative brief, a written specification of the visual covering things like message, format, on-image text and brand. Claude hands that brief to the owner or the owner's designer, and the skill's ad copy reference says that at that point "it is complete work."